Priya maintains a test harness that logs each mouse action from an automated desktop session, and she would rather write one parser than five. In the Claude API's beta Messages reference, the computer toolset's mouse tool-use blocks share one layout, so a single parser works. `BetaComputerLeftClickToolUseBlock`, `BetaComputerLeftMouseDownToolUseBlock`, `BetaComputerLeftMouseUpToolUseBlock`, `BetaComputerMiddleClickToolUseBlock` and `BetaComputerMouseMoveToolUseBlock` each carry `type: "tool_use"` (the default value), a string `id` matching `^[a-zA-Z0-9_-]+$`, an `input` specific to the action, a `name` giving the action, `toolset_name: "computer"`, and an optional `caller`.

```json
{
  "type": "tool_use",
  "id": "move_01",
  "input": {"coordinate": [320, 240]},
  "name": "mouse_move",
  "toolset_name": "computer"
}
```

Her parser reads the common fields first, then switches on `name` to interpret `input`, because the action name and its input are the parts defined separately for each action.